Someone who wants a chat on their iPhone to end in a drafted email, a new calendar event, a reminder or a place on a map can use the Claude app's integration with iOS apps. It reaches Messages, Mail, Calendar, Maps, Reminders and Location Services, along with compatible third-party apps. Every Claude plan includes it, although Team and Enterprise members have no access to the location tool at this time. The health features are narrower still: they are a US-only beta for Pro, Max and Ultra plans.